In "Voice and Intelligence: Building the Human Interface for Customer Experience", an on-demand webinar with speakers from Anthropic and Vapi, the first listed topic has two parts. One is why voice is the highest-intent channel. The other is why CSAT, the customer satisfaction measure, hasn't moved in a decade. Both premises are claims made by the webinar's page on claude.com, which lists them under the heading "What you'll learn".